Setting `HTTPS_PROXY` for a runner in a Claude Code self-hosted environment (Team and Enterprise plans, public beta, off by default) configures use of a corporate egress proxy, but one destination is exempt. The runner and its sessions disregard the variable for that destination and open direct connections to it. The exempt destination is the self-hosted Agent Proxy, a distinct credential-adding proxy that needs Claude Tag and is in public beta.